Amara is building a sheet-music viewer as an MCP App, a widget that Claude displays in a sandboxed iframe. She needs a specialist notation font that Claude doesn't provide. On ordinary websites she links such fonts from a public CDN, so her first thought is to add that CDN to the app's allowlist.

The better route for an MCP App is to bundle the third-party font into the widget itself. The allowlist she would edit is `resourceDomains`, inside `_meta.ui.csp` on the UI resource, and it does more than permit font files: each listed origin also joins `script-src` and `style-src`. Allowlisting a public CDN would let it serve executable code to her widget.

Amara ships the notation font with her bundle and leaves the CDN out. Her list keeps only `https://assets.claude.ai`, which the SDK helper `applyHostFonts` needs in order to load Claude's Anthropic Sans font.